**Architecture memo: where Managed Agents conventions end in a shared API wrapper**

An internal admin tool talks to Claude Managed Agents (beta) and also calls Models, Message Batches, Files and Skills. The first draft of its wrapper applied one pager and one throttle to every call. This memo explains why the wrapper now configures both per endpoint.

**Pagination has two schemes.** Most Managed Agents lists take a `page` cursor and return `next_page`. Message Batches, Models and several Admin API endpoints work another way: the request carries `after_id` or `before_id`, and the response returns `has_more`, `first_id` and `last_id`. The wrapper stores a scheme name with each endpoint and picks the pager from it. Whoever adds an endpoint copies its pagination fields from that endpoint's reference page.

**Request throttling covers only the listed groups.** The Managed Agents request-per-minute (RPM) limits apply per organization to Agents, Sessions, Vaults and Environments. Calls to Files and Skills do not belong in those counters, since those endpoints follow the standard tier-based rate limits.

**Token limits are tracked apart from request limits.** The RPM limits stand separately from the Messages API token limits. The link between them is inference: when a model runs inside a session, it consumes the organization's standard ITPM and OTPM, its input and output tokens per minute. The tool's capacity view therefore includes session inference in the organization's token totals.

| Area | Paging | Rate limiting |
|---|---|---|
| Managed Agents lists (most) | `page` / `next_page` | Per-organization RPM |
| Message Batches, Models | `after_id` / `before_id` | Configured separately in the wrapper |
| Files, Skills | Check the endpoint's reference page | Standard tier-based limits |